A developer at a garden-supply retailer has been asked for two things: an assistant in the store's app that helps customers buy, and perhaps later another one for back-office staff. She works in Claude Code and wants guidance there instead of starting from an empty folder.

The commerce-builder plugin fits this job. It is a Claude Code plugin in Anthropic's GitHub repository anthropics/commerce-agents, and it provides six skills and four commands. They are for building a shopping agent (one a business embeds in its app for customers) or a merchant agent (one its staff use to run the back office) on the packages in that repository. The plugin also serves teams that already have an agent and want to bring it onto those packages. For a new build, she starts with `/scaffold-commerce-agent`; for an agent already running, the starting point is `/review-commerce-agent`.